# Decision guide: `as-tool` or `fold` for the diagnostics subagent

The support-desk example in anthropics/single-agent-loop-kit (a made-up Tamberwick Home system with a router and six subagents) has one verdict that its answer key treats as open to a fair alternative: the verdict for `diagnostics`. These questions trace the reasoning.

**Does the subagent read a lot?** It does. Every call downloads a device log of 900 lines, about 50 KB. In the synthetic traces that comes to about 30,000 input tokens per call, against 1,000 to 3,000 for the other subagents.

**Does anything else need that material later?** Nothing else needs the log afterwards.

**Does the job fit one bounded call?** It does: serial number in, fault and fix out. With these three answers, the planted verdict is `as-tool`, meaning the subagent is called as a tool.

**Could the big read be removed?** If `fetch_device_logs` returned only the ERR lines, the large read would disappear and `diagnostics` would be a `fold` instead. According to the key, an audit that raises this as an open question has done well. The example keeps `as-tool` so that this path is covered too.

In the key's reasonable worklist, calling diagnostics as a tool sits with four other items: merge `orders` and `shipping`, fold `returns`, fold `account`, and leave `claims`. That list uses all four verdicts, `merge`, `fold`, `as-tool` and `keep`. The `single_loop/` directory shows one end state that follows the key, but matching it is not required. A different result is still right if the eval holds.